How short is "short and lively"? A community radio station's developer has rewritten that phrase five times while trying to get schedule blurbs from Claude that sound like the ones the volunteers write.

The examples pattern for Agent Skills on Claude Platform replaces adjectives with demonstrations. A Skill holds instructions in a `SKILL.md` file that Claude reads when relevant. Where output quality depends on seeing examples, the Skill provides input/output pairs, just as in regular prompting:

```markdown
**Example 1:**
Input: Two hours of 1960s soul records, Friday night, hosted by Dana
Output: Dana spins sixties soul for two hours. Friday night, dancing optional.

**Example 2:**
Input: Call-in gardening advice, Saturday morning
Output: Wilting tomatoes? Ring in Saturday morning and ask the gardeners.
```

Pairs like these convey the desired style and level of detail to Claude more clearly than descriptions alone, which is what the five rewrites were missing.